A memory store lets a Claude Managed Agents agent carry information from one session to the next: user preferences, project conventions, prior mistakes and domain context. Without one, each session starts with a fresh context by default, and the state the agent built up is gone when the session ends. The release status of memory stores is beta, and that status is the same on every model. An agent running `claude-opus-5-6` and an agent running `claude-haiku-4-5-20251001` both use memory stores as a beta feature.